No access request appears when a Claude-made Home Screen widget receives an app's content through a chat or a scheduled task. Most apps that the user has connected to Claude, now or later, are open to that task, and new content stops when the task is deleted. Removing the content by deleting the widget may leave copies behind in places such as the original chat. This applies to custom widgets in Claude for iOS, a beta on Pro, Max, and Ultra.